Google's responsive search ads demand 15 unique headlines, according to Anthropic's January 2026 article on how its Growth Marketing team uses Claude Code. The article adds that this copy needs refreshing every few weeks while keeping brand voice and conveying value propositions. Austin Lau, a growth marketer at Anthropic, described a further constraint: "the copy requirements for Google are less flexible due to the strict character counts."